Slow replies and high thinking-token counts on Claude Opus 4.6 can come from the model reasoning at great length. One remedy lives in the prompt: tell the model to pick a single approach, see it through, and reopen a decision only when new information directly contradicts its reasoning, noting that it can course-correct later if the approach fails. A second remedy lives in the Claude API request, where a lower `effort` value cuts both thinking and total token usage.